Under 2 hours of generation time per manga volume, where it used to be over 10 hours: Anthropic's case study gives this as one result of using Claude for manga translation. The reduction was achieved by Orange, a startup whose localization system has a Claude-powered translation agent model handling the core translation tasks for its English editions.